**Setup errors that go straight to the Anthropic account team**

Contacting the Anthropic account team is the prescribed response to two failures of the MCP tunnel setup component in Claude Enterprise. Look at the status and the text beside it in the setup log. If a 400 concerns your organization's configuration, make contact. Do the same if a 403 reads `Tunnel management API is not enabled`.